A security engineer's pull request fixed several bugs found in review, and a single table row cannot tell that story.

For a PR worth more than a row, the project-artifact skill in anthropics/claude-plugins-official supplies an HTML write-up template, pasted under the status page's Workstreams table. It has sections for What landed, Verification, a collapsible "Confirmed findings (fixed in this PR)" table of bugs and fixes, Commits and Files. The heading carries a status pill, a small label styled by the `.pill.*` classes in the template's CSS:

```html
<h2>PR 1.0 — <a href="#">#NNNNN</a> · short title <span class="pill now">in review</span></h2>
```

The label `in review` uses the `now` class. The labels `merged`, `tested ✓` and `verified ✓` use `done`. While her PR awaits approval it shows `now`, and her bug list goes in the findings table.